With Claude Managed Agents (beta), Anthropic hosts both the surface and the execution of tools. It is meant for stateful agents that the server manages: an agent's config persists, and every session receives a sandbox of its own. Platform support is not universal. On a platform that lacks Managed Agents, the alternative is the Messages API with tool use, and the `claude-api` Agent Skill documents which platforms support it among its deployment constraints.